Priya maintains a small internal tool built on the Model Context Protocol (MCP), and she has drafted a note about an attack pattern that seems to affect MCP clients in general. She cannot tell which of the community's many groups should read it first.

Her starting point is the MCP Security Interest Group (Security IG), the Interest Group of the MCP community that serves as the first stop for MCP-specific security topics. The group vets incoming threats, security-relevant proposals and disclosure questions. Once it has validated a piece of work, it routes that work to its owner, which is a Working Group or a SEP (a numbered MCP proposal). Priya can raise her note in the `#security-ig` channel on the MCP Contributors Discord, which is open to anyone, and let the group decide where it belongs.